**I keep tweaking my Claude Code plugin skill's description and trying one prompt by hand to see whether it fires. Is there a more systematic way?**

Use an eval. Write an eval case that has a `tool_used: Skill` grader, then run it from your shell:

```shell
claude plugin eval
```

This measures how often the skill triggers across realistic prompts, which a single manual trial can't tell you. Rerun it after every change to the description so you can see whether the edit helped.

If the plugin has no eval suite yet, `claude plugin eval init` scaffolds one. Run that from the plugin's root, meaning the directory holding `.claude-plugin/plugin.json` or the skill's `SKILL.md`.